### Waiting out, or stopping, day-long MCP retries

For as long as about a day, Claude Code may continue trying to reach a remote Model Context Protocol (MCP) server that dropped during an interactive session and was then marked as failed. You have two choices in that period. One is to leave it alone and wait. The other is to open `/mcp` and toggle the server off for the project, which ends the attempts and keeps its configuration. The panel signals this situation by labeling the failed server `retrying`.